Resuming yesterday's half-finished data migration begins with looking at whatever notes were left behind. In the Python SDK call below, nothing the developer wrote asks `claude-opus-5-6` to do that. The Claude API supplies the request itself: because the memory tool appears in `tools`, it appends a system prompt instruction to view the memory directory before anything else, starting with a `view` command to check for earlier progress. Your application then runs that `view` against its own storage.

```python
import anthropic

client = anthropic.Anthropic()

message = client.messages.create(
    model="claude-opus-5-6",
    max_tokens=2048,
    messages=[{"role": "user", "content": "Continue the data migration."}],
    tools=[{"type": "memory_20250818", "name": "memory"}],
)
```